Shell commands that fail or are refused in a Claude Desktop SSH session, with no "A required sandbox isn't available" card on screen, can point to a sandbox on the host that broke after passing its startup check. The check under `sshHostSandboxUnavailable` set to `refuse` let the session begin, and every command meant for the sandbox is now affected. Whoever administers the host has to repair the sandbox.